**Q: First plugin for Claude Code here! I put `process.sh` in a `scripts` folder inside the plugin. Could someone show a hook that runs it?**

Point the hook's `command` at `${CLAUDE_PLUGIN_ROOT}`, which Claude Code replaces with the absolute path of the plugin's installed version. This shell-form hook (one whose command string goes to a shell) is registered on the `PostToolUse` event:

```json
{
  "hooks": {
    "PostToolUse": [
      {
        "hooks": [
          {
            "type": "command",
            "command": "\"${CLAUDE_PLUGIN_ROOT}\"/scripts/process.sh"
          }
        ]
      }
    ]
  }
}
```

The escaped double quotes around the variable keep a path with spaces as one word. The default location for a plugin's hook configuration is `hooks/hooks.json` under the plugin root.